**Q: If I register a Slack channel through the Claude Tag API, Claude joins it automatically, right? And what does the call look like?**

No, the setup request doesn't add Claude to the channel in Slack. Someone in the channel still does that, and for a private channel Claude has to be added in Slack before you set it up. The call itself, in the beta Claude Tag API for Claude Enterprise plans, is a POST with Slack's workspace and channel IDs plus any settings you want:

```bash
curl -X POST \
  "https://api.anthropic.com/v1/organizations/claude_tag/slack_channels" \
  -H "content-type: application/json" \
  -H "x-api-key: $ANTHROPIC_API_KEY" \
  -H "anthropic-version: 2026-10-21" \
  -H "anthropic-beta: experimental-claude-tag-2026-10-21" \
  -d '{
    "slack": {
      "workspace_id": "T01ABCD2EFG",
      "channel_id": "C05HJKL6MNP"
    },
    "settings": {
      "enabled": true,
      "instructions": "Answer in the language of the question."
    }
  }'
```